A developer at a language-tutoring site is moving a lesson-review job from hand-started sessions to a timer. He wrote a validator for his session setup code that allows no system-type event in the opening list, and he plans to reuse it unchanged for the timed version.

The reused check would be stricter than necessary. In Claude Managed Agents, a scheduled deployment creates a session each time its cron schedule fires, and its `initial_events` field lists the events that kick off each run. A deployment's `initial_events` also accepts `system.message`, which a session's `initial_events` does not. His validator should allow that type for deployments and keep excluding it for sessions.

A `system.message` doesn't satisfy the starting-event rule, though: the list must still contain at least one `user.message` or `user.define_outcome`. Deployments require the `managed-agents-2026-04-01` beta header, set automatically by the SDK for `client.beta.deployments.*` calls.